**`Read` output of type `"file_unchanged"` (Python Agent SDK, before Claude Code v2.1.317)**

`"file_unchanged"` was an output type of the `Read` tool before Claude Code v2.1.317. It meant the file had not changed since Claude last read it in the session, so the content was not repeated and `file` held only `filePath`. The `source` key was `"seeded"` when the earlier copy came from a CLAUDE.md or memory file loaded at startup rather than a Read call.

```python
{
    "type": "file_unchanged",
    "file": {
        "filePath": str,
    },
    "source": "seeded" | None,
}
```